Volume and urgency together point to the right Claude Platform feature. Take a backlog of thousands of product reviews that Claude should classify, where the labels are collected later and no user is watching for each reply. The job is large and has no real-time requirement, so the requests can be handled asynchronously. The feature for that is batch processing.